Migration checklists exist for both models launched on December 21, 2026: one for Claude Opus 5.6 and one for Claude Sonnet 5.6. Each is meant to be completed before switching from the matching 5.5 model. A breaking pattern named for both upgrades was editing a conversation. Code written for Claude Opus 5.5 or Claude Sonnet 5.5 can break on its successor if it edits the system prompt, the tools, or earlier messages of a conversation.